# How to resume or rerun a workflow in the TypeScript Agent SDK

The `Workflow` tool in the TypeScript Agent SDK answers each invocation with a `WorkflowOutput` object. That object carries the handles needed to come back to the run later, and which handle applies depends on where the run executes.

**1. Confirm that the run started.** Look at `error` before anything else. When the workflow script fails its syntax check, the output has `error` set alongside `status: "async_launched"`, and the script is never executed. When `error` is absent, remember that the output is only an acknowledgment returned right after the invocation was accepted. The run's final result is delivered later as a task completion.

**2. Find out where it runs.** A `status` of `"async_launched"` means an in-process run, and `"remote_launched"` means the run was dispatched to a cloud session. If `taskType` is present, it agrees with the status: `"local_workflow"` for the first case and `"remote_agent"` for the second. In both cases `taskId` is the identifier of the background task for the run.

**3. Resume an in-process run.** Keep `runId`, the workflow run identifier, and supply it as `resumeFromRunId` on a later `Workflow` invocation.

**4. Resume a cloud run.** A `remote_launched` run has no `runId`. Its resume handle is the cloud session URL, which appears in `sessionUrl`.

**5. Rerun with changes.** `scriptPath` points to the workflow script persisted for this run. Edit that file, then pass the path back as `scriptPath`. The workflow runs again without the script being sent a second time.

| Goal | Field to read | How it is used |
| - | - | - |
| Resume in-process | `runId` | Pass as `resumeFromRunId` |
| Resume in the cloud | `sessionUrl` | The URL is the resume handle |
| Rerun an edited script | `scriptPath` | Pass back as `scriptPath` |